Graduate students return to one thesis-feedback conversation all semester, and the Go backend lets the API summarize it when it grows too long. Replies are brief, so the output cap is 2,000 tokens. On Claude Opus 5.6, a summary occasionally ends mid-sentence or never appears.

The cap is too low for compaction (beta), the feature that writes those summaries. Claude Opus 5.6 writes long ones, and a low `max_tokens` can leave a summary cut off or missing. In Go and C# the field is `MaxTokens`; in Java and PHP it is `maxTokens`.

On every request that can compact, set the limit as follows:

* at least 16,000 in general
* at least 64,000 at `xhigh` or `max` effort

If the service uses `xhigh` effort for full chapter reviews, those requests need the 64,000 floor, while ordinary turns need 16,000.